**Connecting a Kotlin MCP server to standard input and output**

For a Kotlin Model Context Protocol (MCP) server to communicate over STDIO, the process's two standard streams have to be handed to the SDK. Input is converted with ``System.`in`.asInput()``, and output becomes `System.out.asSink().buffered()`. Nothing else should write to stdout, since that would damage the JSON-RPC messages. The MCP Kotlin SDK class that accepts both streams, input first, is `StdioServerTransport`:

```kotlin
StdioServerTransport(System.`in`.asInput(), System.out.asSink().buffered())
```